To size the step limit for a hiking-trail guide, a TypeScript developer counted the app's own function calls: fetch the trail, fetch the user's gear list, save the plan. Hikes that need heavy web research now reach the limit earlier than the arithmetic predicted.

The missing term is paused turns. When the server-side sampling loop behind Claude API tools like web search reaches its iteration limit, the response has `stop_reason: "pause_turn"`. The tool runner (the beta SDK helper that drives the tool loop) resumes these by itself from `@anthropic-ai/sdk` 0.121.0 in TypeScript and `anthropic` 1.1.0 in Python, and each resume counts toward `max_iterations`.

The developer should set `max_iterations` with room for resumes on top of the expected tool rounds. Earlier releases don't resume: they end the runner and return the paused turn as the final message, with no error.